`skills/debug-zoom/SKILL.md` is the debugging skill among the primary entry skills of the Zoom Plugin, a Zoom developer plugin in the anthropics/knowledge-work-plugins repository. Its purpose is to isolate the layer of a Zoom integration that is failing. In the plugin's README it appears as the `/debug-zoom` slash workflow for triaging a broken integration.